# Streaming a response with the Anthropic Python SDK

Streaming lets a Python program work with Claude's reply while it is still arriving. The helper for this in the Anthropic Python SDK is `client.messages.stream()`. It returns a `MessageStreamManager`, which is a context manager, and entering it yields a `MessageStream`. That object does three jobs: it can be iterated, it emits events, and it accumulates messages as the data comes in.

```python
from anthropic import AsyncAnthropic

client = AsyncAnthropic()

async with client.messages.stream(
    max_tokens=1024,
    messages=[{"role": "user", "content": "Say hello there!"}],
    model="claude-sonnet-5-6",
) as stream:
    async for text in stream.text_stream:
        print(text, end="", flush=True)
    print()
```

The synchronous client offers the same interface with the `async` and `await` keywords removed.

## Two ways to read

The example reads `.text_stream`, a lens that iterates over the text deltas and nothing else. Iterating the stream object directly, with `async for event in stream`, gives events instead, and `event.type` tells you which kind each one is.

## Waiting for the end

Three methods block until the stream has been read to completion. They differ in what they hand back:

| Method | Purpose |
|---|---|
| `until_done()` | Waits for the stream to finish |
| `get_final_message()` | Waits, then returns the accumulated `Message` object |
| `get_final_text()` | Waits, then returns all `text` content blocks concatenated together |

## Lifetime

The stream lives as long as the `async with` block. When the context manager exits, the stream is cancelled. To stop sooner, call `stream.close()` (awaited on the async client), which aborts the request.